# Which URL and credential does a file download need?

The Download File endpoint, `/v1/files/{file_id}/content`, has example requests for four platforms. All four send `anthropic-version: 2026-10-21`, while the base URL and the authentication method depend on where you reach Claude.

| Platform | Host | Authentication |
|---|---|---|
| Claude API | `api.anthropic.com` | API key as bearer token |
| Claude Platform on AWS | `aws-external-anthropic.$AWS_REGION.api.aws` | AWS SigV4 signature |
| Google Cloud (Anthropic managed) | `claude.googleapis.com` | gcloud access token as bearer token |
| Microsoft Foundry | `$ANTHROPIC_FOUNDRY_RESOURCE.services.ai.azure.com` | `api-key` header |

**If you call the Claude API directly,** put your Anthropic API key after `Bearer`:

```bash
curl https://api.anthropic.com/v1/files/$FILE_ID/content \
    -H 'anthropic-version: 2026-10-21' \
    -H "Authorization: Bearer $ANTHROPIC_API_KEY"
```

**If you use Google Cloud (Anthropic managed),** the URL names your project and workspace, and the bearer token is an access token printed by gcloud:

```bash
curl https://claude.googleapis.com/v1/projects/$ANTHROPIC_GOOGLE_CLOUD_PROJECT/locations/global/workspaces/$ANTHROPIC_GOOGLE_CLOUD_WORKSPACE_ID/invoke/v1/files/$FILE_ID/content \
    -H 'anthropic-version: 2026-10-21' \
    -H "Authorization: Bearer $(gcloud auth application-default print-access-token)"
```

**If you use Microsoft Foundry,** the host starts with your resource name, the path starts with `/anthropic`, and the key goes in a header named `api-key`:

```bash
curl https://$ANTHROPIC_FOUNDRY_RESOURCE.services.ai.azure.com/anthropic/v1/files/$FILE_ID/content \
    -H 'anthropic-version: 2026-10-21' \
    -H "api-key: $ANTHROPIC_FOUNDRY_API_KEY"
```

**If you use Claude Platform on AWS,** sign the request with curl's `--aws-sigv4` option, and send the `x-amz-security-token` and `anthropic-workspace-id` headers along with it.